**A simulation is half done and Claude's reply was dropped**

Halfway through a long simulation, the tool emits some intermediate numbers. Claude's previous response was cut off by `max_tokens` in the middle of a tool call and left out of `messages`, so the closing `user` message still has the block that first marked the simulation as `"running"`. The application on the Claude Messages API changes nothing in that block and holds the numbers until the simulation ends, when they go into the final result. The async tools rule behind this is that output doesn't belong in a call's first running result.